**Terraform keeps service accounts in state when admin access is missing**

Losing `org:admin` access doesn't make the Anthropic Terraform provider drop managed service accounts, workspace service accounts or federation resources from state. On the Claude API, a login or federation profile without that access gets "not found" for them, which leaves their existence unknown. Plan, apply and destroy all halt in that situation, and the state entries stay. Recovery takes an `org:admin` credential whose user or service account holds the admin organization role, supplied to the managing provider block, followed by another run. The error to recognize reads like "Cannot tell whether the resource exists".